Whether the risk left over after existing mitigations is acceptable, or needs further work, is recorded under "Residual risk", the last of seven fields written for every risk. Ahead of it come Scenario, Who gets hurt, How likely, How bad if it happens, Existing mitigations and Gap. The list of risks itself is meant to stay short, with a target of 2-5 distinct items rather than 15. Claude receives these instructions from feature-risk-assessment, a skill in the Product Counsel plugin (`product-legal`) of Anthropic's `claude-for-legal` repository.